**22 detectors, LLM adjudication and investigator packets**

A 22-detector deterministic sweep is one of three components in the approach Claude for Healthcare takes to finding fraud, waste and abuse (FWA); the other two are LLM adjudication and investigator packets. Payers are the intended users. Anthropic packages this as the `fraud-detection` skill, at `skills/fraud-detection` in the plugin from the anthropics/healthcare repository, which is provided as-is for evaluation against test or sandbox systems.